**Q: I assumed the page text from a Claude web fetch stays hidden on Anthropic's side and I only get Claude's summary. Is that how it works?**

No. Content retrieved by the web fetch tool (`web_fetch`) is returned in the API response. In a streamed Messages API response, it arrives in a `web_fetch_tool_result` block like this one:

```json
{
  "type": "web_fetch_tool_result",
  "tool_use_id": "srvtoolu_xyz789",
  "content": {
    "type": "web_fetch_result",
    "url": "https://example.com/article",
    "content": {
      "type": "document",
      "source": {
        "type": "text",
        "media_type": "text/plain",
        "data": "Article content..."
      }
    }
  }
}
```

The page text sits in the `data` field of the document. A second party is also involved in every fetch: the publisher of the site. That publisher might retain data about the request, such as the fetched URL and request metadata, under its own policies.